**Is thinking compatibility between Claude Fable 5.2 and the other recent models two-way? I'd like measured results, not theory.**

The measured result was one-way. In tests on the Claude API on 2026-11-25, Claude Fable 5.2 read thinking blocks from Claude Fable 5.1, Claude Opus 5.5, Claude Sonnet 5.5, Claude Haiku 5.5 and Claude Opus 5. In each case `input_transformations`, the list that reports dropped blocks, came back as `[]`.

The reverse direction lost the reasoning. All five of those models dropped Claude Fable 5.2's blocks, and the requests still returned HTTP 200. With the beta header on, a drop of this kind is reported as:

```
{"type": "thinking_dropped", "reason": "model_binding_mismatch", "path": ...}
```

That reason means the receiving model can't read blocks from the model that produced them.